A developer at a catering company, Tunde, is adding a lunch order bot to Zoom chat. He knows the three menu options he wants to offer, but he is unsure how an employee's choice travels from the chat window back to his code.

The team-chat skill of the partner-built Zoom plugin, kept in the anthropics/knowledge-work-plugins GitHub repository, gives a three-step pattern for dropdown selects with Zoom's Chatbot API:

1. Send a card with a select/dropdown element.
2. The user selects an option and submits, or triggers an action.
3. Handle the selection via webhook and update state.

For Tunde, the bot first sends a card whose dropdown lists the meals. An employee picks one and submits it. The selection then reaches his application through a webhook, an incoming event that his code handles, and that handler updates state by recording the order.